A property-management platform answers tenants' maintenance questions with the Claude API from three places: the web portal, the mobile app and an SMS bot. The team wants each tenant's traffic to be distinguishable to Anthropic and needs an order of work for the sprint.

User profiles cover this, and setup begins with two steps. First, create a user profile for each end customer, here each tenant, and send the profile's ID on every request made for that tenant. Second, check that the end customers' requests actually carry a user profile ID. With three entry points, that check would reveal a channel, such as the SMS bot, that was missed. A third step applies only to platforms offering end customers zero data retention (ZDR) in promptable offerings on certain models.